**Q: None of the preset scenarios in the Agent SDK workshop fit what I want to build. Do I have to pick one anyway?**

You don't. The breakouts in Anthropic's Agent SDK workshop (`02-breakouts` in `anthropics/agent-sdk-workshop`) include `freeform/`, which is meant for participants who already have their own use case in mind.

`freeform/` is a blank canvas with the full component library: the pre-built tool categories and sub-agents that agents in the breakouts are assembled from. It has the same shape as every other breakout, so you still select components and write the system prompt in `config.py`. The difference is that you bring the use case, where breakouts such as `sre-agent/` or `chief-of-staff/` supply one.